The internal catalog of a hotel concierge product shows every skill and assistant by name, with an expandable row for past revisions. The names load, but each expanded row comes back with an access error.

The catalog's role on Claude Platform on AWS holds only the two `List` actions in AWS IAM. `ListSkills` maps to `GET /v1/skills` and `ListAgents` maps to `GET /v1/agents`, and neither reaches the versions of a single item. Listing a skill's versions (`GET /v1/skills/{id}/versions`) is authorized by `GetSkill`, and listing the versions of a Claude Managed Agents agent (`GET /v1/agents/{id}/versions`) is authorized by `GetAgent`.

The developer adds `aws-external-anthropic:GetSkill` and `aws-external-anthropic:GetAgent` to the role. `GetSkill` brings more than the version list, because it also authorizes downloading a version's content at `GET /v1/skills/{id}/versions/{version}/content`.